Customers' questions sometimes appear twice in Yusuf's conversations, because his error handler simply sends the same message again after any failure.

He uses a message thread, the Anthropic Python SDK beta feature that keeps a conversation on the server. When `send()` or `stream()` fails, the length of `thread.messages` shows what to do. If it is longer than before the call, the thread kept the message, and the retry is `send()` with no messages. Otherwise the same call is made again.

```python
message = {"role": "user", "content": "It's been two weeks."}
before = len(thread.messages)
try:
    reply = thread.send(message)
except Exception:
    if len(thread.messages) > before:
        reply = thread.send()
    else:
        reply = thread.send(message)
```

A retry can resend the whole history, so Yusuf should pass strings and lists, not open files, generators or paths that change.